**What comes back after renaming an RBAC Group**

A successful rename through the Claude API's `POST /v1/organizations/rbac_groups/{rbac_group_id}` endpoint, which only Claude Enterprise organizations can call, responds with the group itself. In Anthropic's example response with status 200, `name` is `"Engineering"`, `id` is `rbac_group_012rppKaSVsmTo6NqRDXQXNF`, and `role_ids` is a list holding `rbac_role_016J8xVtKpDq3Wy9ZmN2hR4s`. The same response has `source_type` set to `"direct"`, `type` set to `"rbac_group"`, and the timestamps `created_at` and `updated_at`. Update RBAC Group returns these fields as an `RBACGroup` object.